CLI sign-in serves your own computer, Workload Identity Federation serves CI, servers and clusters with an identity provider, and App Attest serves iOS and macOS apps. Though their settings differ, all three Claude API methods deliver the same kind of credential: an access token that is short-lived and valid for one workspace in your organization. None of them involves a key that you must create, copy or rotate.